**Memory stores stopped mounting after we dropped `Run()`**

*Go service, Claude Managed Agents self-hosted worker (beta). Memory stores worked under the always-on `Run()` loop. Since switching to a webhook handler that calls `HandleItem()`, they aren't there. Same environment key. Ideas?*

Check whether you forward the work item's secret. Mounting a session's memory stores requires that per-session secret, which comes with the claimed work item. A worker polling through `Run()` (`run()` in Python and TypeScript) already holds it, so you never had to think about it. Your webhook handler claims items on its own, which makes passing the secret along your responsibility.

The argument name differs by SDK:

- Go: `WorkSecret` on `HandleItem()`
- TypeScript: `workSecret` on `handleItem()`
- Python: `work_secret` on `handle_item()`, written as `work_secret=work.secret`